**Setting allowed tools and a permission mode when creating a client (Python Agent SDK)**

Settings such as the list of allowed tools or the permission mode can be supplied when a Python Agent SDK client is created. For example, a session might allow the `"Bash"` tool and use the `"acceptEdits"` mode. Both values go into a `ClaudeAgentOptions` object, which is then passed as `ClaudeSDKClient(options=options)` in the `async with` line.

```python
from claude_agent_sdk import ClaudeSDKClient, ClaudeAgentOptions

options = ClaudeAgentOptions(allowed_tools=["Bash"], permission_mode="acceptEdits")


async def run():
    async with ClaudeSDKClient(options=options) as client:
        await client.query("Count from 1 to 100 slowly, using the bash sleep command")
        async for message in client.receive_response():
            print(message)
```